Claude API calls from a `limited` sandbox in Claude Managed Agents (beta) work only if the environment's `allowed_hosts` lets the sandbox reach `api.anthropic.com`. Even then, the API rejects some calls, depending on what the call does and which organization owns its key. Fewer of them are rejected before December 14, 2026. A separate rule holds in every environment: do not give the agent an API key or access token for the Claude API, even in a vault.